**Q: We use a Claude apps gateway. I planned to add `inferenceModels` to the policy and put `prefer1m` on a model, as I would for Claude Desktop on another LLM gateway. Will that work?**

No. A Claude apps gateway doesn't accept `inferenceModels` in its policy's `desktop` block. Both `behavesAs` and `prefer1m` are set on a model in that list, so you can't set either one there.

For context, `inferenceModels` is where an administrator lists models for Claude Desktop. `behavesAs` maps an unrecognized model ID to a Claude model, and `prefer1m` produces a single model picker entry for which the session assumes a 1M-token context window. With a Claude apps gateway, follow the guidance titled "Extended context in Claude Desktop" instead.